**Before we commit a product to Claude Fable 5.2, I need to know how new it is and how long it will stay around.**

Claude Fable 5.2 (`claude-fable-5-2` on the Claude API) came out on November 9, 2026, and its status is listed as Active (latest). Retirement will happen no sooner than November 9, 2027, one year after the release date.

Read that retirement date as an earliest possible date. It tells you the model won't be retired before November 9, 2027, and it does not say that retirement will take place on that day. For planning, it marks the minimum period of availability.